When a Claude Enterprise organization has some groups that its identity provider provisioned and others that people made in claude.ai, a script using the Admin API can tell them apart. Those from the identity provider are labeled `scim`, and those made in claude.ai are labeled `direct`. Each group carries this label in its `source_type` field.